**Meeting notes: sizing translated help articles for a Claude API search feature**

*Agenda item.* The localization group wants to know how many tokens each translated article will take up when it is sent to Claude.

*Background given by the engineer.* Claude does not process characters directly. Text submitted for evaluation is encoded from a series of characters into a series of tokens, the smallest individual units a language model works with. A token may match a whole word, part of a word, one character, or even a byte in the case of Unicode. The translators had never run into this, which is normal: tokens usually stay hidden for anyone working at the "text" level, and they become relevant once the exact inputs and outputs of the model are under examination.

*Proposal raised.* One translator suggested dividing every article's character count by 3.5.

*Objections.* The figure of approximately 3.5 characters per token describes English text on Claude models that predate the newer tokenizer, which Claude 4.7 and later models and Claude Mythos Preview use. How many characters a token represents on Claude depends on two things, the model and the language. The articles are not in English, and the team has not yet picked a model, so the shortcut is unsafe on both counts.

*Outcome.* The group will not publish character-based estimates. Once the model is selected, the engineer will run token counting on each translated article with that same model, since that is how exact counts are obtained for Claude.

*Actions.* The product owner confirms the model. The engineer then reports one count per article and language, labeled with the model used.